**I've written code for years. Is the Wix plugin for Claude only a site generator for non-technical people, or does it do anything for developers?**

It serves developers as well. Although the plugin's marketplace title is "Wix: AI website builder & custom domains", the listing has a separate part that begins "For developers: build and deploy Wix apps". For that audience, the Wix plugin for Claude is for building, managing and deploying Wix sites and apps with AI-assisted development. Its scope therefore covers apps as well as sites, and it extends past the initial build to management and deployment.